**Q: I want to feed my own generated frames into a Zoom Video SDK session like a fake webcam. I assume I join first and attach it afterwards?**

The order is the other way round. The Zoom plugin's Linux Video SDK guide, in Anthropic's knowledge-work-plugins repository, sets the virtual camera before joining the session:

```cpp
// 2. Set before joining
session_context.externalVideoSource = new VirtualCamera();
```

`VirtualCamera` is a class implementing `IZoomVideoSDKVideoSource`, with five methods: `onInitialize`, `onStartSend`, `onStopSend`, `onPropertyChange` and `onUninitialized`. `onInitialize` supplies the `IZoomVideoSDKVideoSender*`, the object that frames are later sent through, and the class stores it in a member:

```cpp
void onInitialize(IZoomVideoSDKVideoSender* sender,
                 IVideoSDKVector<VideoSourceCapability>* caps,
                 VideoSourceCapability& suggest) override {
    sender_ = sender;
}
```